**Defining things once in commerce-agents**

All three paths in anthropics/commerce-agents (Managed Agents, the Claude Agent SDK and the Messages API) draw on a single definition of every mechanism. That definition sits in the core of the shopping or merchant role, or in `commerce_common`. Domain-specific material stays out of the core and remains inside the vertical that needs it. For contributing UI, the repository's CLAUDE.md gives a vertical one route, named `PresentationExtension`.